**Q: Hedged requests cut our slow tail on the Claude API but cost extra. Isn't the fastest configuration the only headline that matters?**

No. Hedged requests add a second attempt's cost for each task that reaches the deadline, so they're a lever that costs money. Once such a lever has been measured, lead with two results side by side: the best configuration at no more than today's cost, and the best within your cost limit.

Each answers a different question. The first shows what the changes give with no money added. The gap between it and the second is what the extra dollars buy. Reporting only the faster, dearer configuration hides what the other changes did. Recommend one of the two, say what would change that choice, and leave the decision to whoever owns the budget.